A competition problem that resists a quick attack may be short of time rather than short of capability. That idea decides what happens after an abstention in Anthropic's math-olympiad plugin. The first attempt is a tight-budget run of 8 solvers working by pure reasoning for roughly 15 minutes. If that run declines to claim a solution, the Math Olympiad Solver skill turns to its fallback, which is named deep mode.